The `[]` suffix marks an array filter in the Claude Platform Compliance API, with `activity_types[]` as an example. The suffix is part of the parameter's defined name. Leaving it off produces a name that the endpoint does not recognize, and the Compliance API rejects unrecognized query parameters instead of ignoring them. The response is a 400 `invalid_request_error` that names the parameter sent and, since a missing suffix is a near miss, suggests the defined name.